Priya, a backend developer, wants to back up one long conversation from the Claude Code CLI before reinstalling her laptop, but she can't find it anywhere inside her repository.

Claude Code keeps session transcripts outside the project. A session is a saved conversation tied to a project directory, and by default its transcript is a JSONL file at this path:

```text
~/.claude/projects/<project>/<session-id>.jsonl
```

The `<project>` part is the working directory path with every non-alphanumeric character replaced by `-`, so Priya should look for a folder that resembles her repository's path with hyphens where the slashes were.

Very long paths look different. When the converted name exceeds 200 characters, Claude Code truncates it to 200 characters and appends a hash of the full path, which keeps the directory name within filesystem limits.